Lena has spent twenty minutes searching her MCP server's logs. Her invoicing connector was supposed to hand Claude an exported spreadsheet, the file never appeared, and the logs show a normal response.

Server logs are the wrong starting point for a failed file transfer (the experimental MCP extension `io.modelcontextprotocol/files`), because the server isn't told when Claude refuses its response. Lena should read the tool result in Claude Code first, since it can say why the transfer failed.

If the result gives no reason, she checks which requests reached her server and which reached her storage. The pattern narrows the cause. No call to the server, a first upload call with no upload to storage, an upload with no second call, and a download target with no `GET` each point to different checks.